"Deeper analysis" is the heading under which Omega Point groups four capabilities of its connector for Claude. They are historical stress tests, a factor hedge finder, earned-vs-bought analysis and risk-model evaluation. Omega Point is an investment intelligence platform, and this group appears in its Claude marketplace listing after intraday positioning, two kinds of attribution, the stock move explainer and security screening.